**Three places seem able to decide a value on a self-hosted Claude Managed Agents server: defaults, YAML, env. What's the order? And what does a typo in the YAML do?**

The environment variable wins, then the settings file, then the default. Every setting has a key, and most have a variable too, though not all.

Take the log level, which defaults to `info`:

```yaml
logging:
  level: warn
```

With this file the server uses `warn`. If `CMA_LOGGING__LEVEL` is also set to `debug`, the variable overrides the file and the server uses `debug`.

A typo that produces an unknown key is fatal at startup. The server doesn't start when its settings file has an unknown key, and the error says where that key is.